**Q: Which agent handles my prompt in agent view if I don't specify one? And can I change the fallback?**

In Claude Code's agent view (research preview), the `--agent` flag of `claude agents` sets the subagent used when a dispatch prompt doesn't name one. Without the flag, agent view uses the `agent` setting if you have set one, and otherwise the built-in catch-all `claude` agent.

```bash
claude agents --agent <name>
```

Replace `<name>` with your subagent's name. A prompt names a subagent in one of two ways: by mentioning it as `@name`, or by using its name as the first word. Naming a subagent in the dispatch input overrides both the `--agent` flag and the default, so you can still route an individual task elsewhere.